**Q: Is Claude Tag limited to a fixed list of integrations? And with dozens of tools in our stack, where would you begin?**

Any service with an HTTP API can be added as a Claude Tag connector, which is a credential that lets Claude act in that service from Slack channels. You aren't confined to the well-known names.

For a starting point, six categories cover most of the work teams give Claude:

1. Knowledge and docs
2. Code
3. Data warehouse
4. Monitoring
5. Issue tracking
6. Go-to-market

Begin with the categories that match what your teams already do. An engineering group might pick code, monitoring and issue tracking, while a sales group might pick go-to-market and knowledge and docs.